**Which `SessionStart` matcher catches branched Claude Code sessions**

Running `/branch`, making a background copy with `/fork`, sending a conversation to the background, and adding `--fork-session` to `--resume` or `--continue` share one trait in Claude Code: each produces a new session derived from an existing one. A `SessionStart` hook meant to react to these cases uses the `fork` matcher. A plain `--resume` or `--continue` without `--fork-session` falls under `resume` instead.